When Claude Code displays `In order to access this model, your organization or workspace must have data retention enabled.`, the selected model needs data retention, and the way forward under Zero Data Retention (ZDR) is to move to one that remains available. Claude Opus 5.5 qualifies, and this command selects it:

```
/model claude-opus-5-5
```

A repeat of the message calls for changing the model wherever it was originally set.